**What goes wrong if I forget about `web_search` and `web_fetch` while upgrading self-hosted Claude Managed Agents from 0.14.0? Is it a loud failure?**

It's loud for some agents and silent for the rest. Web tools are off by default in releases after 0.14.0, and the result depends on how each agent is defined:

- An agent that names `web_search` or `web_fetch` and leaves that tool on can't start sessions.
- Other agents lose the tools with no error.

The second case is the easier one to miss, because sessions still start and nothing reports a problem. If your agents use either tool, turn on web tools as part of any upgrade from 0.14.0 or earlier.